**`defer_loading` must agree on every enabled browser member**

`defer_loading` controls whether the definition of Claude's browser use tool is deferred for tool search. It defaults to `false`, is written per member in `configs`, and has to resolve to one value across all enabled members. If the four optional members (`javascript_exec`, `file_upload`, `read_console`, `read_network`) remain disabled, deferring means setting it on the other 27:

```json
{
  "type": "browser_toolset_20260801",
  "configs": {
    "navigate": { "defer_loading": true },
    "screenshot": { "defer_loading": true },
    "zoom": { "defer_loading": true },
    "left_click": { "defer_loading": true },
    "right_click": { "defer_loading": true },
    "middle_click": { "defer_loading": true },
    "double_click": { "defer_loading": true },
    "triple_click": { "defer_loading": true },
    "hover": { "defer_loading": true },
    "left_click_drag": { "defer_loading": true },
    "left_mouse_down": { "defer_loading": true },
    "left_mouse_up": { "defer_loading": true },
    "mouse_move": { "defer_loading": true },
    "scroll": { "defer_loading": true },
    "scroll_to": { "defer_loading": true },
    "type": { "defer_loading": true },
    "key": { "defer_loading": true },
    "hold_key": { "defer_loading": true },
    "wait": { "defer_loading": true },
    "read_page": { "defer_loading": true },
    "find": { "defer_loading": true },
    "get_page_text": { "defer_loading": true },
    "form_input": { "defer_loading": true },
    "new_tab": { "defer_loading": true },
    "list_tabs": { "defer_loading": true },
    "switch_tab": { "defer_loading": true },
    "close_tab": { "defer_loading": true }
  }
}
```